After two years of building a recipe-recommendation service, a team's Claude Console organization holds keys named "test2," workspaces from abandoned prototypes, and invitations nobody answered. A developer is asked to tidy up and keep things tidy.

The Claude Platform Admin API manages members, workspaces, invites, and keys programmatically, and its best practices make a good routine:

- Give workspaces and API keys meaningful names and descriptions.
- Audit member roles and permissions regularly.
- Archive unused workspaces.
- Delete pending invites that are no longer needed.
- Monitor API key usage, audit each key's `expires_at` (`null` means no expiration), and rotate keys periodically.

A key audit can start from this Python SDK listing:

```python
client = anthropic.Anthropic()

api_keys = client.organization.api_keys.list(limit=10, status="active")

for api_key in api_keys:
    print(f"{api_key.name}: {api_key.expires_at}")
```

Replacement keys for rotation are created in the Claude Console, because the Admin API can't create them.